**Q: Which Compliance API endpoint produces the audit log CSV for a claude.ai organization?**

The CSV doesn't come from the Compliance API. The audit log export is its own feature in claude.ai. Open **Organization settings** and go to the **Data and privacy** page, where owners and primary owners can download a CSV of organization events.

If you want events from code, use the Compliance API's Activity Feed at `GET /v1/compliance/activities`. It returns JSON `Activity` records to any key that carries the `read:compliance_activities` scope. The two overlap but are not equivalent: the export is significantly narrower, with a capped lookback window, CSV as the only output, and no access to chat, file, or project content.